**Q: Chatting with our release manager today, I claimed that once the release-gate script is in place, an engineer has no way to influence what it decides. Was I overselling it?**

Somewhat. A Claude Code hook script, which runs before Claude acts and can allow, ask, or block, runs with the environment of the session that starts it. An engineer who changes that environment can still change the gate's answer, even to allow a production release.

Moving the hook into managed settings stops an engineer's own settings from switching it off, but this limit still applies there. Calling `jq` by absolute path (`/usr/bin/jq`) prevents one specific trick, a different `jq` earlier on PATH, without removing the general limit.